**Why can't I sign the MCP tunnel's server cert with the shared internal CA that lots of our teams request certificates from?**

Because it opens a path to impersonation. With the "Your own server certificate" option on a Claude Enterprise MCP tunnel, the tunnel trusts the certificate authority (CA) that you add to it. Someone who holds a connect token, the token stored in the deployment's `tunnel-connect` Secret, can pose as your proxy if they can also obtain a certificate for your tunnel domain from that CA. A CA that many teams can request certificates from makes that second condition easier to meet. Dedicate the CA to the tunnel: create a self-signed root CA for it, and issue the server certificate directly from that root.